A paused dynamic workflow run does not keep a Claude Managed Agents (beta) session in the `running` state, so the session can go idle with work unfinished. For that reason a client following runs applies two tests before stopping: zero open runs, and a stop reason of `end_turn` on the `session.status_idle` event. A TypeScript loop labeled `loop`, with `openRuns` as its `Set<string>` of unended run IDs, checks them together:

```typescript
loop: for await (const event of stream) {
  switch (event.type) {
    case "session.status_idle":
      if (openRuns.size === 0 && event.stop_reason.type === "end_turn") break loop;
      break;
  }
}
```

An idle caused by your own interrupt doesn't count if a run ended since the last idle that counted.